**`id` (`ID` in C# and Go) as the handle for token rotation**

`id`, written `ID` in C# and Go, identifies a GitHub repository resource on a Claude Managed Agents (beta) session. Updating the resource through this value rotates the repository's authorization token while the session exists. The value is returned at session creation time, and `GET /v1/sessions/{session_id}/resources` also returns it for each resource on the session.